**My Zoom Video SDK app joins fine, but the video never shows up and sometimes audio won't start. Where do I even begin?**

Begin with the order of your API calls. The Video SDK session lifecycle reference in the partner-built Zoom plugin, part of Anthropic's knowledge-work-plugins repository, says that many "video not showing" and "audio not starting" threads are caused by calling APIs out of order. The reference says many, not all, so a correct sequence doesn't rule out other causes, but it is a sensible first check. Compare your code against the sequence that the reference treats as canonical: create the client, call `init`, call `join`, get the stream with `getMediaStream`, start audio and video and render based on events, then leave the session and clean up.